# Questions and Answers: Data Handling and Confidence in scANVI Label Transfer

These answers reflect the scvi-tools skill in the bio-research plugin of Anthropic's knowledge-work-plugins repository. Label transfer predicts cell types in unannotated query data (`adata_query`) from an annotated reference (`adata_ref`).

**Which expression values does the reference need?**
It needs raw counts, stored in `adata_ref.layers["counts"]`. They are copied from `adata_ref.raw.X` if that is present and from `adata_ref.X` if not.

**How is the reference gene set chosen?**
`sc.pp.highly_variable_genes` is run with `n_top_genes=3000`, `flavor="seurat_v3"` and `layer="counts"`, plus `batch_key="batch"` when the data has a batch column. The reference is then cut down to the selected genes.

**Can the query keep its own gene set?**
No. Using the reference's genes is flagged as critical. The query is restricted to `adata_ref.var_names`, reference genes absent from it are filled in as zeros, the order is matched to the reference, and its counts are saved in `layers["counts"]`.

**What about batch effects between the datasets?**
The skill credits scANVI with handling them. It also lists two other strengths: a joint embedding of reference and query in a shared space, and probabilistic label transfer.

**Where does a cell's confidence come from?**
The query model's `scanvi_query.predict()` returns labels, whereas `scanvi_query.predict(soft=True)` returns probabilities. Taking `max(axis=1)` of those gives each cell's prediction score.

**How are predictions checked?**
The evaluation step prints the average score and counts cells below 0.5 as low confidence. It then runs `sc.pp.neighbors(adata_query, use_rep="X_scANVI")` and `sc.tl.umap(adata_query)`, and colors the UMAP by predicted cell type and prediction score.